**ARGUMENTS and EXAMPLES in a command's documentation comment**

ARGUMENTS and EXAMPLES are headings in the HTML comment that documents a Claude Code slash command, according to the documentation-patterns reference of the plugin-dev command-development skill. ARGUMENTS describes each argument, with type information, valid values or ranges, and defaults. EXAMPLES gives concrete usage that covers common use cases, edge cases and expected outputs.

```markdown
ARGUMENTS:
  arg1: Description of first argument (required)
  arg2: Description of second argument (optional, defaults to X)

EXAMPLES:
  /command-name feature-branch main
    → Compares feature-branch with main

  /command-name my-branch
    → Compares my-branch with current branch
```